A tunnel token in Claude Enterprise outlives the employment of whoever created or deployed it: it remains valid after that person leaves. The response depends on which MCP (Model Context Protocol) tunnel token is involved. Replace any connect token that the person handled. For a setup token, have an Owner (a member with the Owner or Primary Owner role) revoke it, then check the tunnel's certificate authorities (CAs).